An editor who looks after public sample code spots a model name in a submitted notebook that she has never seen on any published list. She wants the review to catch names like that without depending on her memory. The `model-check` command in the anthropics/claude-cookbooks repository includes this as its third check, worded as "Flag any internal/non-public model names".

Claude has a point of comparison for the check, because the command first has it fetch the current list of allowed models from https://platform.claude.com/docs/en/about-claude/models/overview.md. The check covers only the changed files explicitly listed in the prompt. Any internal or non-public name that Claude finds there is flagged, and it reaches the editor with the other findings in a comment on the pull request.